Feature flags let Anthropic turn certain Claude Code features on; Claude Code fetches the flags from Anthropic, and the features they control are flag-gated. When Anthropic turns one of these features on, your first Claude Code session after the change can still be without it. This matches what can happen in a first session after an install or an upgrade. Once a session has fetched the flags and saved them on the machine, the next start there has the feature.